Deleting a floor map in Zoom Workspaces uses a `write` scope rather than a `delete` scope, and it is the same one used to add or update a map. Viewing a location's floor map uses `workspace:read:location` or its `:admin` variant. The granular-scopes reference in the Zoom plugin, found in Anthropic's knowledge-work-plugins repository, names the shared OAuth scope for adding, updating and deleting as `workspace:write:location`, also available as `workspace:write:location:admin`.